An operations director at a logistics firm has given her staff AI agents, yet the work moves at its old pace, and she wants to know what a company further along learned. Rakuten offers one account. In a Q&A with Anthropic about Claude Managed Agents, a suite of composable APIs for building and deploying cloud-hosted agents, Yusuke Kaji, General Manager of AI for Business at Rakuten, was asked for the biggest lesson. He named a hypothesis that Rakuten validated through its journey: "you need to completely transform the way you work to maximize the 'marginal returns to intelligence.'"

Kaji described one such change at Rakuten. The company once broke work into well-defined chunks for an agent. With agents able to work for hours, it shares the objective or end state and the agent decides the tasks. In his words, "we delegate goals, not tasks."